**Case study: an environment-gated deployment job that calls Claude**

The repository `your-org/your-repo` has a deployment job gated by a GitHub environment named `production`, and that job needs the Claude API. The team uses Workload Identity Federation (WIF): the run obtains a signed identity token from `https://token.actions.githubusercontent.com`, which is GitHub's hosted issuer, and exchanges it for a short-lived Anthropic access token that authorizes the job's API calls.

**Working out the subject.** The token's `sub` claim records the repository and the trigger context, in a form that depends on the kind of run:

| Run | `sub` form |
|---|---|
| Push to a branch | `repo:<owner>/<repo>:ref:refs/heads/<branch>` |
| Pull request | `repo:<owner>/<repo>:pull_request` |
| Environment-gated deployment | `repo:<owner>/<repo>:environment:<name>` |

The third row applies here, so the deployment's subject is `repo:your-org/your-repo:environment:production`.

**Fetching the token.** With `id-token: write` granted to the job, the team chooses JavaScript over a curl command. The `actions/github-script@v8` action provides `core.getIDToken(audience)`:

```yaml
- name: Fetch GitHub OIDC token
  uses: actions/github-script@v8
  with:
    script: |
      const fs = require('fs');
      const token = await core.getIDToken('https://api.anthropic.com');
      fs.writeFileSync('/tmp/gha-jwt', token);
```

**Telling Anthropic what to trust.** A team member goes to `platform.claude.com/keys/workload-identity`, the Workload identity page of the Claude Console, clicks **Connect workload** and selects the **GitHub Actions** tile. The wizard registers GitHub as the federation issuer, creates a service account, and creates the federation rule that decides which runs can authenticate. The team uses the environment subject above as the rule's `subject_prefix`. Sending the issuer and rule values to the Admin API is the alternative to entering them in the wizard.